A security engineer edits the file where her organization's proxy for Claude Code keeps its secret definitions, restarts the proxy, and gets `secret config: entry 2 of 3 (ids sorted)`. She inspects the second entry from the top and finds nothing wrong with it.

The self-hosted Agent Proxy's start error `secret config: entry <n> of <m> (ids sorted)` counts entries of the secrets file in id order, which can differ from the order they're written in. If her file lists the ids `payments`, `analytics`, and `crm` in that sequence, sorted order is `analytics`, `crm`, `payments`, and entry 2 is `crm`. She fixes the entry at that sorted position and then restarts the proxy.